**`DISABLE_TELEMETRY` in Claude Code**

`DISABLE_TELEMETRY=1` turns off the usage metrics that Claude Code sends by default when it uses the Claude API.

```bash
export DISABLE_TELEMETRY=1
```

These metrics describe latency, reliability and usage patterns. They travel over TLS to Anthropic and to third-party logging infrastructure, and they never include code, prompts or file paths. The variable also disables feature-flag evaluation, and Remote Control can become unavailable as a result.